At the start of each term, a university lecture-capture coordinator receives a batch of new recordings. They must be brought into the video library, sorted by course, tagged, and given captions and correct descriptive details. She wants to do this by talking to Claude.

For a library hosted on Brightcove, the Brightcove MCP server, which connects Claude to a Brightcove account, covers both halves of the job. For organizing, it lets users search, create and update videos, playlists, folders, labels and custom fields. For bringing recordings in, it lets users start and monitor ingests, and manage captions, audio tracks and metadata.

She could ask Claude to start an ingest, check on its progress, and then update a course playlist. According to the plugin's Claude marketplace listing, tools that change or delete data are marked as destructive, so the assistant asks for confirmation before running them.